Each month a finance analyst at a marketing agency splits the Claude bill across client accounts by hand, guessing which work belonged to which claude.ai Project. A developer offers to automate the split in Java.

The usage and cost reports fit this job. Version 3.20.0 of the Anthropic Java SDK, released on 2026-12-10, added filtering and grouping of those reports by claude.ai Project, and also by Project tag. The same release added support for Project tags in the Admin API. With 3.20.0 or later, the developer can group costs by Project for a detailed view, or filter and group by Project tag.

One further addition in 3.20.0 concerned monitoring: beta telemetry destinations gained `delivery_health.traces`.